**Display labels for `organization_type` in Python**

*I want friendly names in a report built from the Compliance API's List organizations response. Which cases do I map?*

Map three known values and keep one fallback. `claude_enterprise` is a claude.ai organization on the Enterprise plan, `claude_team` is a claude.ai organization on the Team plan, and `claude_platform` is a Claude Console organization. Any other kind, such as a claude.ai organization on a different plan, has `null`. Anthropic can add values, so an unrecognized string should take the same path as `null`. In Python, with `org` as one parsed record from `data`:

```python
LABELS = {
    "claude_enterprise": "claude.ai Enterprise",
    "claude_team": "claude.ai Team",
    "claude_platform": "Claude Console",
}
label = LABELS.get(org["organization_type"], "Other")
```

Both `None` and unknown values land on `"Other"`.